**Claude Tag in a Slack channel: visibility and access**

Claude Tag works in the open when you tag it in a Slack channel. Everyone in the channel can see what Claude does in the thread, including its checklist and its results, and anyone there can reply to steer the work. Access is defined per channel by an admin, who sets what Claude can reach. That access is the same for every person who asks Claude for something in the channel.